**Why returning a new plan in `updatedInput` does not change it in Claude Code**

A `PreToolUse` hook in Claude Code normally alters a tool call by returning `updatedInput`, but the plan presented by `ExitPlanMode` is a limit on that mechanism. Whenever the tool input carries the plan file's path, Claude Code ignores the plan text and path placed in `updatedInput` and re-reads the file from disk after the hooks finish. The way to revise the plan, then, is to modify the file itself. Its location comes to the hook in `tool_input` as `planFilePath`.